# Briefing: Auto Mode, Cost and Gateways in the Pull Request Review Crew

**Context.** The pull request review crew in anthropics/claude-quickstarts runs in auto mode, a permission mode in which commands are checked either on the server or by Claude Code's own classifier. Where the check happens affects both the bill and how far a step gets.

**Baseline cost.** In the authors' tests on 98 pull requests, the default Balanced setup cost $1.03 a pull request and a single plain Opus session cost $0.70. The two were close on the 73 known bugs, at 52.7 and 50.0 fixed. On other real faults, as graded by Claude models, the crew led with 117.3 against 88.0.

**What the baseline leaves out.** Those runs used dontAsk mode. The authors made one run of the default in auto mode, and it matched them. A server-side check costs nothing, but where Claude Code ran its own classifier, that added about $0.74 a pull request.

**Effect on limits.** Requests to Claude Code's own classifier are billed. They count toward the cost shown in the crew's comment and toward the caps, so a step can hit its limit sooner.

**Gateways and proxies.** A gateway or proxy placed between the crew and the API may drop auto mode's check. Claude Code can then refuse the commands that need the check, and the crew reports the run as not finished. There are two remedies: have the gateway or proxy pass the check through, or set `CREW_PERMISSION_MODE=dontAsk`.